The Zoom plugin's iOS Video SDK lifecycle guide places a condition on when local media begins. Its fourth operational step reads "Start local media after join success callback." In other words, an iOS app built on the Zoom Video SDK should wait for the callback reporting that the join succeeded, and only then start its own media. The guide is part of the Video SDK skill in the partner-built Zoom plugin for Claude, in the anthropics/knowledge-work-plugins GitHub repository.